**Setup's finished. Who can change Claude's on-call later, and where? I'm a Claude Tag admin and wondered if I have the same controls as our Owner.**

To change the Claude Tag on-call after setup, go to `claude.ai/oncall`. Outside setup, two roles manage its Access bundle, which is the set of connections, repositories, and skills Claude uses for incident work in Slack:

* **Owner:** can edit the bundle in Give Claude access, set per-channel access, and change the monthly spend limit.
* **Claude Tag admin, on the Enterprise plan:** can edit the bundle and set per-channel access.

Your controls therefore overlap with the Owner's on the bundle and on per-channel access. For a change to the monthly spend limit, go to your Owner.